`tunnel-setup` is the Kubernetes Secret to delete if you stored a setup token for a Helm install of the Claude Enterprise MCP tunnel stack. Remove it first, once setup passes:

```bash
kubectl -n mcp-tunnel delete secret tunnel-setup
```

If the install has another name, put that name where `mcp-tunnel` appears. The deletion doesn't revoke the token, which can still add or revoke a certificate authority (CA) on the tunnel until it expires or an Owner revokes it under **Setup tokens** on the tunnel's page. Docker Compose installs skip both the Secret and this command.